**Q: My understanding is that when the privilege-log-review skill puts ❌ on an entry, it has already pulled the privilege claim off my log. Correct?**

That is mistaken. In the privilege-log-review skill of Anthropic's claude-for-legal litigation-legal plugin, ❌ means confidently not privileged, but it is only a recommendation recorded for the attorney, not an action taken against the log. Claude is told not to strip a privilege designation based on its own assessment. The per-entry format makes this explicit:

```
[If ❌: one-line reason — but the designation stays on the log until the attorney removes it]
```

The report's table of ❌ entries is labeled "Recorded, not executed," and the attorney removes a designation only after reviewing the rationale.